**Q: I'm getting lost among the Claude products. When would I pick Claude Tag instead of Cowork or Claude Code?**

Ask yourself whose work it is and where it lives. Claude Tag fits team work in shared Slack channels: someone tags `@Claude` into a thread, and the channel sees the request, the progress, and the result. Cowork or Claude Code fits personal work on your own files. So a slowdown that your platform team is discussing in Slack suits Claude Tag, while editing files of your own suits Cowork or Claude Code. Check your plan too, since Claude Tag is limited to Team and Enterprise plans on Anthropic's first-party service.